**Adding your own panels and controls to Claude Code**

To put a clickable button, a text field, a pane, or a strip above the prompt into a Claude Code session, write a mod. The same tool fits when the goal is to alter something Claude Code draws itself rather than to add something new. Mods are Claude Code plugins with hook code. Besides drawing, they respond to presses and input, and they hold on to values across redraws and across sessions.